`disableAutoUpdates`, `installedUpdateEnforcementHours`, `autoUpdaterEnforcementHours` and `autoUpdaterIdleRestartHours` control update blocking and restart timing in Claude Desktop on 3P (third-party deployments), and they share one rule. In an MDM (device management) profile that holds only app-behavior keys, the app ignores user or server values that could undo the key. Set any such values that you use in MDM.